Some interfaces let a user close the card showing Claude's multiple-choice questions and type a general remark that isn't tied to any one question. A Claude Agent SDK app with that kind of interface passes the remark back in the optional `response` field of its `AskUserQuestion` reply, which sits in the updated input next to `questions`. Apps whose UI offers no such dismissal should leave `response` unset and report the user's selections through `answers`.